A developer building a product catalog wants to query nested JSON by path inside MySQL and does not know where to begin. With VillageSQL, which is MySQL with extensions, he can build that capability as an extension. The steps are to install the VillageSQL Skills plugin from the Claude marketplace and then invoke its builder skill with a description:

```
/vsql-extension-builder Build a JSON path query extension for MySQL
```

This example prompt starts the full 7-phase workflow from scratch. The workflow begins automatically at Phase 0, where two things are asked of him: he describes the extension he wants, and he confirms his environment.